**Q: I've been cramming all my tool arguments into one string and parsing it, because I thought Claude tools only took flat inputs. Is there a better way?**

Yes. On the Claude API, a tool's `input_schema` (the JSON Schema for its arguments) can contain nested objects, arrays and optional fields. Here is the schema of a `create_calendar_event` tool, written as a Python dict:

```python
input_schema = {
    "type": "object",
    "properties": {
        "title": {"type": "string"},
        "start": {"type": "string", "format": "date-time"},
        "end": {"type": "string", "format": "date-time"},
        "attendees": {
            "type": "array",
            "items": {"type": "string", "format": "email"},
        },
        "recurrence": {
            "type": "object",
            "properties": {
                "frequency": {"enum": ["daily", "weekly", "monthly"]},
                "count": {"type": "integer", "minimum": 1},
            },
        },
    },
    "required": ["title", "start", "end"],
}
```

`attendees` is an array of email strings, and `recurrence` is a nested object holding an enum and an integer of at least 1. Both are optional, because `required` lists only `title`, `start` and `end`.